# The Eight Steps of `/create-docker-mcp-tunnel`, in Order

Anthropic's mcp-tunnels plugin lets Claude reach an MCP server inside a private network through an Anthropic MCP tunnel. Its command `/create-docker-mcp-tunnel` sets this up in eight steps. Two of them are done by the user in the Claude Console, and the command runs the rest.

1. **Preflight.** The command checks Docker, Docker Compose, OpenSSL and outbound connectivity.
2. **Create the tunnel (Console).** The user creates the tunnel and copies its domain. The tunnel token stays out of the chat and is placed in a locked-down, gitignored `.env` file.
3. **Certificates.** OpenSSL generates a certificate authority (CA) and a server certificate, carrying the exact extensions the tunnel requires.
4. **Register the CA (Console).** The user uploads `ca.crt`, and the tunnel goes Active.
5. **Upstream.** The command either scaffolds a verifiable FastMCP sample server or wires up an MCP server the user already has.
6. **Proxy config and Compose.** It writes `mcp-proxy.yaml` and a `docker-compose.yaml` with digest-pinned images and the cloudflared tunnel agent.
7. **Start and verify.** The container stack is brought up, and the command checks the proxy and tunnel logs.
8. **Call it from Claude.** Finally, the command shows how to reach the tunneled server from Managed Agents and from the Messages API.

The two Console steps fall on either side of certificate generation: the tunnel is created in step 2, but it becomes Active only after the CA produced in step 3 is uploaded in step 4.